Go's tool runner (beta) for the Claude API has no take-over, the technique some SDKs offer of sending the assistant message and tool results yourself so that a call is denied from the loop. `AppendMessages` does not serve as one, and the Go SDK has no other method for it. A check that decides whether a tool may run therefore has to sit in the tool's handler, which can return a "user declined" result instead of executing.